**We use Claude Platform on AWS. To retrieve a skill version, do I reuse my api.anthropic.com curl with the bearer key?**

The AWS call looks different: it has a regional host and is signed with SigV4 using AWS credentials. This is the Get Skill Version request:

```bash
curl https://aws-external-anthropic.$AWS_REGION.api.aws/v1/skills/$SKILL_ID/versions/$VERSION \
    -H 'anthropic-version: 2026-10-21' \
    --aws-sigv4 "aws:amz:$AWS_REGION:aws-external-anthropic" \
    --user "$AWS_ACCESS_KEY_ID:$AWS_SECRET_ACCESS_KEY" \
    -H "x-amz-security-token: $AWS_SESSION_TOKEN" \
    -H "anthropic-workspace-id: $ANTHROPIC_AWS_WORKSPACE_ID"
```

The region appears both in the hostname and in the `--aws-sigv4` string. Your access key ID and secret go in `--user`, the session token travels in `x-amz-security-token`, and the workspace is named in the `anthropic-workspace-id` header. The path `/v1/skills/$SKILL_ID/versions/$VERSION` is the same one used on api.anthropic.com.